"How people check Claude's work", the Anthropic Education Report of September 2026, processed its interview data in two ways. For thematic coding, which means sorting accounts into recurring themes, an LLM coded the full corpus against the research questions, and the exact list of transcripts behind every theme was retained for audit. The survey module was handled differently: it was parsed deterministically. The report names LLM-assisted coding as one of its limitations.